**Q: My reading is that the Modal quickstart deliberately keeps the environment key away from the agent by default. Is that correct, and what does the Sandbox authenticate with instead?**

That is correct. The Modal demo in anthropics/claude-quickstarts keeps the environment key, the credential used to poll the self-hosted environment's work queue, in the webhook function. The reason is that the agent in the Sandbox runs arbitrary bash, so it can read whatever the Sandbox holds. The Sandbox therefore receives the work item's per-session `secret` and nothing else. The sessions token inside that secret is scoped to the one session, which means a leaked token cannot claim another session's work.